In an escape-room venue's control software, Claude will act as a hint-giver. The developer wants his own code to decide after every player message whether to call Claude, unlock a door or stay silent. A colleague suggests that a ready-made agent product would save work.

Anthropic provides two routes for building with Claude. The Messages API gives direct model prompting access and is best for custom agent loops and fine-grained control. Claude Managed Agents is an agent harness that comes pre-built, can be configured, and runs in managed infrastructure; it is best for long-running tasks and asynchronous work.

The hint-giver is a custom loop in which the venue's code controls each step, so the Messages API fits. If the owner later asks for a job that works for hours in the background drafting new puzzle storylines while nobody waits on it, that job matches Claude Managed Agents.